**Skip the check (Claude Tag gateways)**

**Skip the check** is an option in the Claude Tag **Connect a gateway** dialog for a gateway that can't be reached from the internet yet. A gateway is a service you run between Claude and your internal systems, and the option registers it without the console's connection check. After selecting it, the admin fills in **Reason for skipping** and clicks **Connect without the check**. In the **Gateways** table, the gateway's **Connection check** result then reads **Skipped** rather than **Passed**, and the reason appears under **Details**.